**Q: I have a `.zshenv`. With the sandbox on, Claude Code now asks before running some Bash commands that set a variable, and in `claude -p` it refuses them. Is this intended?**

Yes. Claude Code 2.1.349 (December 16, 2026) changed sandboxed sessions to ask before a Bash command that sets a variable runs outside the sandbox. In `claude -p`, the release made Claude Code refuse the command instead of asking. The behavior has a condition: it applies if your shell reads a startup file, such as `.zshenv`, for every command. So three things come together in your case: the session is sandboxed, the variable-setting command would run outside the sandbox, and your shell reads that kind of startup file each time.